Unrequested geometry showing up in Autodesk Fusion, or a read-only call failing with the message "cannot modify," can mean that the connector is replaying a script from earlier. Claude should halt at that point and have the user restart Fusion. This symptom and remedy are documented as an edge case of design-space-explore, the CAD variant generation skill in Anthropic's Claude for Manufacturing plugin.